**Q: I assumed the most specific level always wins in Claude for Government Config. Why do some settings behave differently?**

That rule holds for only one kind of setting. Every Config setting in Claude for Government has a fixed kind, which decides how its values combine across the chain of levels that runs from the Anthropic default down to organization group settings. There are four kinds:

- **Simple value:** each level replaces it, and the most specific level that set it wins.
- **Restriction:** each level below the tenant can tighten it but not loosen it.
- **Collection:** entries accumulate from each level.
- **Product switch:** it turns a whole product on or off, and an administrator's off can't be undone at a lower level.

Most settings are simple values, which is why your assumption usually works. A lock from a higher level also stops lower levels from changing a setting.